Knowing only a user's time zone is enough to localize results from Claude's web search tool. The Claude API needs at least one location detail, chosen from `city`, `region` (region or state), `country` and `timezone`, plus a `type` that must be `approximate`. These go in the optional `user_location` parameter of the tool definition:

```json
{
  "type": "web_search_20250305",
  "name": "web_search",
  "user_location": {"type": "approximate", "timezone": "America/Los_Angeles"}
}
```